The computer-use-best-practices quickstart, titled "Computer and Browser Use with Claude", is a project in Anthropic's GitHub repository anthropics/claude-quickstarts. Its README labels it "a reference implementation for instructional purposes only." Developers are expected to read the code, understand how it works and modify it for their own use case. It is not designed to be imported as a library, and it should not be treated as a production-ready SDK.